**Q: Claude's Microsoft 365 connector has new permissions. Can we approve just what our tools need, or is it all or nothing?**

Both routes exist. For only the permissions your tools need, an Owner on a Team or Enterprise plan runs the permission check (**Test permissions**) from Claude. For everything the connector requests, a Global Administrator opens the admin consent link for the **M365 MCP Server for Claude** app and accepts, replacing `YOUR_TENANT_ID` with the Directory (tenant) ID from **Entra admin center > Overview**:

```text
https://login.microsoftonline.com/YOUR_TENANT_ID/adminconsent?client_id=07c030f6-5743-41b7-ba00-0a6e85f37c17
```

Selecting **Grant admin consent** on that app's **Permissions** page in the Entra admin center approves the same full list.